**Some kinds of refusal get rescued by server-side fallback and other kinds never do. Same app, same settings. Why would the type matter?**

Because Claude API server-side fallback, which retries a declined request on another model, looks at the refusal's category. The category can leave you with a refusal by two separate routes.

One is exclusion. Server-side fallback has categories that it never retries.

The other depends on your configuration. With server-side fallback set to `"default"`, routing relies on a recommended model, and some categories don't have one, so the refusal comes back to you.

Read `stop_details.category` on the refused responses to see which categories are involved. Of the two routes, exclusion is the more common. You can retry on another model in your own code only where the category allows it.